A translator named Mateo volunteers on an open-source documentation project. He comments on an issue, tags @claude to ask for a small fix, and is told that he doesn't have permission to trigger it, although the maintainers use it daily.

The project runs the Claude Code GitHub Action (anthropics/claude-code-action), which lets Claude answer questions and implement code changes on GitHub PRs and issues. Only users with write permissions to the repository can trigger Claude through it. The action's FAQ describes this as a security feature that prevents unauthorized use.

What matters is the access level of the person who writes the comment. Mateo's mention will be refused unless he has at least write access to the repository, so a maintainer must grant him that access, or someone who already has it must tag @claude.